**Zoom Meeting SDK Web error 4011**

Error 4011, NOT_ALLOW_CROSS_JOIN or "Cross-account join blocked", appears when an app has not been published on the Zoom Marketplace and attempts to join meetings outside its own account. The Zoom plugin's error-code reference for the Meeting SDK for Web, kept in Anthropic's knowledge-work-plugins repository, offers three alternatives. The developer can publish the app on the Zoom Marketplace, restrict the app to meetings within the account, or authorize the join with an OBF token, which is an App Privilege Token.